**I've read that the recalculation script in Anthropic's xlsx skill doesn't let LibreOffice work on my actual file. Is that so, and how do I run it?**

That is correct. According to the xlsx skill in anthropics/skills, LibreOffice computes the formulas on a copy, and only their values go into your file. The command is:

```bash
python scripts/recalc.py output.xlsx [timeout_seconds]   # default 30
```

The second argument is an optional timeout in seconds, which defaults to 30. The path `scripts/recalc.py` is relative to the skill's directory. The script reports its results as JSON, and the skill makes this step mandatory whenever the workbook contains formulas.